Nothing sits behind the code reviewer at a small parking-meter company: Claude Opus 4.8 reads a diff, and its comments go straight to the two engineers. They want it to stop holding back doubtful findings, but the prompt wording they have seen mentions a later check that they never built.

They can use that wording anyway. The prompt language recommended for Claude Opus 4.8 code review begins like this:

```text
Report every issue you find, including ones you are uncertain about or consider low-severity. Do not filter for importance or confidence at this stage - a separate verification step will do that.
```

These sentences switch off filtering while the model is finding bugs, which matters because Claude Opus 4.8 might withhold issues it judges to be under a stated bar. The prompt is usable with no actual second step, although moving confidence filtering out of the finding step often helps.